A knowledge management lawyer has spent years building her firm's negotiation playbooks, its bank of precedent documents, and its drafting conventions. She worries that a general AI assistant will produce work that ignores all of it and reads nothing like the firm's own.

Anthropic's deployment guide for the legal industry takes up this kind of customization. It describes four means of tailoring Claude: connectors, skills, subagents, and plugins. According to Anthropic, these customize Claude to three things that belong to the organization, namely its playbooks, its precedent, and its house style. The customization applies to a law firm or to an in-house legal team, so a company's legal department can consult the same material. The guide was introduced in Anthropic's May 15, 2026 article "Deploying Claude across the legal industry," which links to it.